An engineering director at a game studio has rolled out Claude Code to forty programmers. Leadership now asks whether people actually use it day to day, and he would like the answer on the team's own internal dashboard rather than in a one-off spreadsheet.

Anthropic's beta Organization API offers an endpoint named Get Claude Code Usage Report for exactly this:

```
GET /v1/organizations/usage_report/claude_code
```

It retrieves usage metrics for Claude Code users, aggregated per day. Anthropic's documentation says the endpoint lets organizations analyze developer productivity and build custom dashboards. The director can call it, store the daily figures, and feed them into whatever charting tool the studio already runs, so that each day of Claude Code activity becomes a data point leadership can see.